**Making sure Claude looks things up online**

Dev teaches cooking classes and wants current recipes and reviews for a make-ahead dessert that a student texted him about. He would like Claude to look online for options, and he isn't sure whether anything must be switched on first.

The feature he needs is Web Search, which lets Claude search online for options such as recipes and reviews. How it starts depends on which version of the interface he has. Where the chat bar offers a Web Search toggle, Dev should make sure it is turned on before asking Claude to research. In the new Claude experience, no web search toggle exists, and Claude searches the web when it helps.

If Dev has the new experience and finds no toggle, nothing is missing. He simply describes what he wants researched and lets Claude search.